# Troubleshooting: Claude calls a tool function with an empty or invalid argument

**Applies to:** Python tool functions in applications built on the Claude API. A tool function is a Python function that Claude can call for additional data.

**Symptom:** A tool, such as a weather lookup, is called with an empty or invalid value for a required parameter, and Claude is given nothing that explains the problem.

**What to check first:** See whether the function validates its inputs. Each required parameter should be tested for being empty or invalid, and the function should raise an error if the test fails.

**What to check second:** Read the wording of the error. Claude can see a tool function's error messages and might retry the call with corrected parameters, so the text should be meaningful. For a weather tool, a clear message such as "Location cannot be empty" names the parameter and the fault, and Claude might then call the function again with a proper location value. A retry is a possibility and not a guarantee.

**Pattern to copy:** This date/time tool validates its parameter and raises a specific message.

```python
from datetime import datetime

def get_current_datetime(date_format="%Y-%m-%d %H:%M:%S"):
    if not date_format:
        raise ValueError("date_format cannot be empty")
    return datetime.now().strftime(date_format)
```

An empty string passed as `date_format` is stopped by the `if not date_format` line, which raises `ValueError("date_format cannot be empty")`. That exact failure is unlikely in practice for a date format, but the same structure of a check followed by a helpful message carries over to parameters such as a location.